**Q: I keep rewriting my style description, and Claude's replies still sound off. Should I scrap it and start over?**

Keep the description and add example replies to the prompt. More rewriting may not help, because a style is hard to put into words.

Claude Academy's tutorial on adding examples, for Claude Platform, illustrates this with a coffee company whose review replies should sound like its roaster, Sam. The description alone ("Write two or three short sentences of plain text, signed Sam. Keep it friendly and down to earth.") produced a friendly reply that said more than Sam would. The company kept that description and added four of Sam's replies, each with the review that Sam answered. Claude's reply to the same customer then sounded like Sam.